**I've been recreating my Claude Code `/loop` jobs every week because they expire after seven days. Is that still the limit?**

Not for new ones. On November 20, 2026, Claude Code 2.1.330 changed recurring scheduled tasks and `/loop` to run for up to 30 days instead of 7. The release also made them say when they end.

Two conditions apply. First, the 30 days hold while the task's session keeps running. Second, the longer limit wasn't applied retroactively: tasks made before 2.1.330 still end at 7 days. If one of your loops predates that release, expect it to stop at the one-week mark, while a loop created on 2.1.330 gets the 30-day window.